When counsel using the Litigation Counsel Plugin (litigation-legal) from Anthropic's claude-for-legal repository find a mistake in a matter's recorded events, the fix is to add a fresh entry that states the correction. The earlier, mistaken entry is left as it was written. This follows from the plugin's rule that matter history is append-only, a rule that applies to the per-matter event log stored at `matters/[matter-slug]/history.md`.